**Q: `claude plugin install` printed "Review what <plugin> can do". If I'm fine with that list, am I covered?**

Only partly. In Claude Code, both `claude plugin install` and `claude plugin enable` can print `Review what <plugin> can do`, and the lines beneath it name broad permissions the plugin grants itself, such as running any shell command without asking. Read them, and if any is unacceptable, remove the plugin with `claude plugin uninstall <plugin>` and the `--scope` you installed it at.

Two limits apply. The warning depends on feature-flag fetching, so it needs that to appear. It also omits some things a plugin can run, MCP servers among them. Review each plugin before installation, including `hooks/hooks.json`, `.mcp.json`, and `bin/`.